**Choosing what to scan with Black Duck Security Scanner**

Black Duck Security Scanner, a plugin in the Claude marketplace, offers AI-powered vulnerability scanning through Black Duck Signal. Anyone about to run it has one main choice to make, which is how much code the scan covers. Its marketplace listing names three scopes.

| If the code in question is | The matching scope is |
|---|---|
| A set of edits tracked in git, the version control system | Git changes |
| One or more specific files | Individual files |
| An entire codebase | A full project |

All three scopes look for the same thing: security vulnerabilities.

The choice of scope is also a choice about what leaves the machine. The listing carries this note: "scanned source content is transmitted to Black Duck's remote analysis endpoint for processing." An endpoint is the network address of a service, and here the service is Black Duck's. The note applies to scanned source content in general and makes no exception for any scope. A developer who selects one file sends the scanned content of that file to Black Duck, and a developer who selects a full project sends the scanned content of that project.

Two tools, or named operations, come with the plugin:

- `run_changes_security_scan`
- `run_security_scan`

The listing gives these two names without parameters or individual descriptions, and it does not state which tool handles which of the three scopes.